**Lab exercise: tell an all-empty column from a partly empty one**

Empty project and tag fields in a Usage and Cost Analytics API report have different causes depending on how many rows are affected. The exercise uses reports by project and project tag (beta, header `analytics-usage-cost-2026-08-24`). The Python below works on `response`, one page of a report already parsed from JSON.

```python
rows = response["data"]
no_project = [r for r in rows if r["claude_project_id"] is None]
no_tags = [r for r in rows if r["tags"] is None]
print(len(rows), len(no_project), len(no_tags))
print([r["tags"] for r in rows[:5]])
```

**If every row lacks a project ID,** check the grouping. `claude_project_id` stays `null` unless the request groups by it. Java calls the field `claudeProjectId` and returns `Optional.empty()`, PHP calls it `claudeProjectID`, C# and Go call it `ClaudeProjectID`, Ruby returns `nil`, and Go returns `""`.

**If `tags` is `None` on every row,** check the grouping again, since `tags` is `null` throughout unless the request groups by a tag.

**If the printed `tags` hold values that your code never finds,** the lookup uses a different spelling. Rows show the tag key as it's stored, so copy the spelling from the last line of output.

**If only some rows are empty,** that is expected. Group by both project and project tag to separate two kinds: rows with no project ID, which carry no tag value either, and rows that have a project ID but no tag value. A filter for usage with no value lists only the rows without a tag value. Reports that include chat and session tags have a separate case, a `null` `tags.claude_apps` value, which this exercise doesn't cover.